The `nonce` parameter carries a random value, at most 512 characters long, in an authorization request for signing in with Claude, a beta feature. `auth.claude.com` returns that value inside the ID token. Sending a `nonce` is recommended rather than required, but an app that does send one has to check the value that comes back.